The `region` argument of `AnthropicVertex` selects the endpoint for a Python SDK request to Claude Models on Google Cloud (Google managed). Under Enterprise Frontier Safeguards (EFS, in beta), it has to be a region in which the platform saved a bucket, for example `us`. The SDK's Google Cloud support must be installed first. The request below also names the end customer through `user_profile_id`.

```python
from anthropic import AnthropicVertex

project_id = "my-project"
profile_id = "uprof_011CZkZCu8hGbp5mYRQgUmz9"

client = AnthropicVertex(project_id=project_id, region="us")

message = client.messages.create(
    model="claude-fable-5-2",
    max_tokens=256,
    messages=[{"role": "user", "content": "Hello"}],
    user_profile_id=profile_id,
)

print(message)
```